`IngestRole`, in Anthropic's Enterprise Frontier Safeguards (EFS) CloudFormation template, creates `anthropic-efs-${RoleDigest}-ingest` (RoleDigest being the stack's 20-character value), the IAM role through which Anthropic writes retained data to a customer-held Amazon S3 bucket. Its `WriteSlabAndMedia` statement allows:

```yaml
Action: ["s3:PutObject", "s3:AbortMultipartUpload", "s3:ListMultipartUploadParts"]
```

These actions apply under `slab/`, `media/`, `safeguards-data/slab/` and `safeguards-data/media/`. A second statement, `EncryptThroughS3`, grants `kms:GenerateDataKey` and `kms:Decrypt` on the bucket's key, usable only through S3. The role has no permission to read or delete objects.